# A pairing session: reading the right EFS fields in Ruby

Two engineers at a platform that offers Enterprise Frontier Safeguards (EFS) through the Claude API were looking at a customer's user profile.

**Priya:** My Ruby script lists our user profiles, and `programs.efs` is `nil` on all of them. Did we lose our approvals?

**Tomás:** A list response can't tell you that. Listing always returns that field empty. It's `nil` in Ruby, `None` in Python and Rust, `Optional.empty()` in Java, and `null` in raw JSON. Retrieve the one profile with `GET /v1/user_profiles/{id}` and the customer's status is there. Our Go and C# colleagues see the same field as `Programs.Efs`.

**Priya:** Retrieved. The `status` is `active`, so I can route this customer to the workspace with Anthropic Human Review turned off.

**Tomás:** Check `features` first. A feature can be `inactive` while `programs.efs.status` stays `active`. The one that lets traffic use that workspace is `human_review_exemption`.

**Priya:** It's `inactive`, but `data_retention_exemption` is `active`. Is that close enough?

**Tomás:** They grant separate things. `data_retention_exemption` lets the customer's traffic use models that normally require data retention. Human review is covered only by the other feature.

**Priya:** What about `programs.edc`? Could that field give us another route?

**Tomás:** It doesn't apply to us. It reports Enterprise Data Controls, and a platform can't offer that program to its customers. Leave it out of the script, and base each decision on the specific feature under `programs.efs.features`.